To check whether the user of an embedded Zoom meeting is the host, an app built on Zoom's Component View calls `client.isHost()`. Listing everyone in the meeting is done with `client.getParticipantsList()`, and details of the current user come from `client.getCurrentUser()`. Although much of the Component View API is Promise-based, the Zoom plugin's skill in anthropics/knowledge-work-plugins shows these three calls with no `await` in front of them.

```javascript
// Check if user is host
const isHost = client.isHost();

// Get all participants
const participants = client.getParticipantsList();
console.log('Participants:', participants);
```